Missing parentheses are the thing to look for in sync raw-response code after moving the `anthropic` Python SDK to 1.x. A 0.x line that read the body of a `.with_raw_response` result as an attribute now needs a method call, and one of the names changes as well. Parsing stays as `r.parse()`, the text is fetched with `r.text()`, and `r.content` becomes `r.read()`.

```python
r = client.messages.with_raw_response.create(...)

# 0.x
print(r.text, r.content)

# 1.x, sync client
print(r.text(), r.read())
```